Evaluation frameworks, domain-specific prompting patterns and emerging model capabilities that can further reduce primary care burden were the areas where a primary care software company expected to collaborate more deeply with Anthropic. Its CEO framed the relationship as long-term and strategic, with clinician-focused AI for primary care at its center. The expectation was voiced by Kyna Fong of Elation Health, whose electronic health record uses Claude for its Clinical Insights feature.